**Can someone trace a user asking "What repositories do I have?" through an app using Claude and a GitHub MCP server?**

With the Model Context Protocol (MCP), where the MCP client links your server to the MCP server:

1. The user submits the question to your server.
2. Your server asks the MCP client for tools. The client sends `ListToolsRequest` and receives `ListToolsResult`.
3. Your server sends Claude the query plus the tools.
4. Claude decides to call a tool.
5. At your server's request, the client sends `CallToolRequest`, and the MCP server calls the GitHub API.
6. Repository data returns as `CallToolResult`, and your server passes the results to Claude.
7. Claude formulates the final answer, which your server delivers to the user.